**Request ID in Resumable Messages support reports**

The request ID of a response is what Anthropic support needs when a Claude API request that uses Resumable Messages returns something unexpected. Resumable Messages is a beta feature, with the beta header `resumption-2026-10-08`, that lets a developer continue an unfinished turn by sending a resumption token in a later request. To report an unexpected response from such a request, take the request ID of that response and send it to support.